**Q: I remember the Managed Agents scheduled deployments docs being built around a daily digest. Is that the main example?**

It isn't. According to the launch-your-agent example bank (collected 2026-06-14), the running example on the Scheduled deployments page for Claude Managed Agents is a weekly compliance scan. It uses the time zone America/New_York and this cron schedule:

```
0 20 * * 5
```

The daily digest you remember probably comes from the launch post, which the bank says also names a daily digest and a nightly data sync as intended uses of scheduled deployments.